A two-person startup hosts its code-review app on Vercel and wants its Claude agent to run test commands on a platform the team already knows. Before wiring anything together, the founders want to know whether someone has written instructions for that setup.

Vercel has. The relevant feature is self-hosted sandboxes in Claude Managed Agents (beta), where a worker process on infrastructure you control runs the agent's tool calls and posts results back. These providers publish their own guides for running it on their platforms:

- AWS Lambda MicroVMs
- Blaxel
- Cloudflare
- Daytona
- E2B
- Fly.io
- GKE Agent Sandbox
- Modal
- Namespace
- Superserve
- Vercel

The startup can follow Vercel's guide. If it later moves to Cloudflare, E2B or Fly.io, each of those has a guide too, and a worker can also be built on a sandboxing platform outside this list.